**Q: Halfway through typing a prompt in Claude Code I start a slash command. It used to offer just one suggestion. Can I see all the matches? Also, must I type a plugin skill's full name?**

Both got easier in Claude Code 2.1.265 (September 8, 2026). Slash commands typed mid-prompt were changed to show their matches in a list, replacing the single suggestion you remember. Outside fullscreen mode, press Tab to open that list.

The same release also made a plugin skill findable by its bare name, so typing the skill's own name after the slash is enough for it to be found. If you still get only one suggestion after pressing Tab, run `claude --version` and check for 2.1.265 or later.